About 750 credits are lost needlessly if a four-segment QuickDesign video is rendered in full from a faulty first segment: at roughly 250 credits each, the plan totals around 1,000 credits, and the three later segments inherit the defect. That multiplier from segment 1 to segment N does not depend on the user's patience, so Claude must still wait for approval of segment 1 even when running in auto mode. The QuickDesign CLI skill uses this arithmetic to justify the approval gate in its Rule 9.